**Q: First time using the launch-your-agent skill in Claude Code. I assume I just paste my Anthropic API key into the chat when it needs one?**

A: No. The skill's only hard rule about keys is that the key never lands in the chat or an exported transcript, and if it does, you will be told to rotate it. The skill instructs Claude to first check whether `ANTHROPIC_API_KEY` is already set in your shell. If so, Claude copies it into `.env` without printing it and asks you nothing. Otherwise Claude pre-creates `./my-agent/.env` with the Write tool, since a shell `> .env` redirect is typically permission-blocked. It runs `chmod 600` on the file, adds it to `.gitignore`, and has you paste the key into the file using its absolute path, because your terminal's working directory may differ from Claude's.